**My build tool works fine in my own terminal, but since I turned on Bash sandboxing in Claude Code it fails when Claude runs it. Why would that happen?**

The sandbox allows commands only a default set of folders and hosts, a host being a website or server. When the program behind a command needs something outside that set, the command can fail. One example is a tool that keeps a cache or build output outside the folder where you started Claude Code, which can fail the first time it writes there.

Both limits can be widened in `~/.claude/settings.json`: `sandbox.filesystem.allowWrite` for folders and `sandbox.network.allowedDomains` for hosts. Keep allowed folders off your `$PATH` and away from shell startup files, and avoid broad hosts such as `github.com`.